`agent.thread_message_received` and `agent.thread_message_sent` are the two event types for agent-to-agent messages in a Claude Managed Agents session (beta, Claude API). `agent.thread_message_received` is a delivery event, written to the target thread's input stream when the message arrives. `agent.thread_message_sent` is an observability event, emitted to the sender's output stream when the message is sent. Each has a `content` array that can contain text, image, document or redacted blocks; a redacted block is a placeholder for content withheld by Anthropic model policy.